A wedding photographer has a stack of drafted replies waiting, and one of them, to a nervous couple, she wants to read in full and send herself right now without approving the rest. The inbox-manager skill in Anthropic's Small Business plugin allows for this through where it puts draft text. Its digest, the short summary of the owner's email, does not contain the draft bodies. They follow underneath it, in the same order as the drafted list, so the digest stays skimmable and any draft can be read before approval.

In the artifact rendering, each draft body is a copy block, using the style guide's copy-button component. She can copy that one reply and send it by hand while the batch stays unapproved.